Returns-analysis, the private equity returns skill in Anthropic's anthropics/financial-services repository, ends with two deliverables. One is an Excel workbook that contains an assumptions tab, the returns calculation, sensitivity tables formatted with conditional coloring, and a scenario summary. The other is a one-page returns summary suitable for an investment committee (IC) deck.